**Can a thread look busy while actually doing nothing? Ours says `running` long after a compaction limit error.**

Yes. In Claude Managed Agents (beta) with async tools, the server can pause scripts when the agent has a lot of unread output, and it can still do so after a stop other than the budget. Unless a call waits on you, the primary thread then holds at `running` until you send a message or an interrupt. With neither for a few hours, you receive a `session.error` event and the thread goes idle with `retries_exhausted`. In two situations the server ends the paused scripts instead: on a subagent's thread, and on the primary thread after an `exhausted` error from outside a model request.